An operations manager is drafting a background briefing for an AI assistant and cannot decide which topics about his company to cover. One outline he can study is the CLAUDE.md context file of the example Chief of Staff agent in Anthropic's claude-cookbooks repository, at `claude_agent_sdk/chief_of_staff_agent/CLAUDE.md`.

That file gives the agent business context under twelve headed sections, in this order: company overview, financial snapshot, team structure, key metrics, current priorities, compensation benchmarks, board composition, competitive landscape, recent decisions, upcoming decisions, risk factors and available scripts.

The business sections hold sample data about a made-up company, TechStart Inc. For example, the team structure section lists a total headcount of 50, and the key metrics section lists 120 enterprise customers. The manager can borrow the headings as a checklist, but the values under them describe only the sample company.